Deadlines that a purchase agreement imposes are marked in the tracker so their origin is visible. A post-closing obligation is turned into a workplan item, placed in the phase matching its due date, and given the value `pa-obligation` in the `deadline_basis` field. A consent listed in the Required Consents schedule is entered with its counterparty and contract type, `required_consent: true`, and its contractual deadline in `pa_deadline`. Claude follows these instructions under integration-management, a skill of the corporate-legal plugin in Anthropic's claude-for-legal repository.